Selecting "All" in a dashboard dropdown has to leave the rows unfiltered. In Anthropic's build-dashboard skill (data plugin, anthropics/knowledge-work-plugins), the combined filter logic checks that a filter has a value before comparing it, as in the region test:

```javascript
const region = getFilterValue('filter-region');
if (region && row.region !== region) return false;
```

When `region` is `null`, the test is skipped and no row is excluded for its region. That `null` appears whenever the dropdown's value is `'all'`, and the conversion happens inside `getFilterValue(selectId)`.